A software shop buys Claude API access through a reseller's gateway. The gateway has two regional servers, and only one of them attaches the shop's Anthropic-issued customer ID. Long coding conversations bounce between the servers and sometimes lose their earlier reasoning.

The ID belongs to a user profile with `access_type` set to `passthrough`, the type for a company that buys API access from you. Switching to or away from a `passthrough` ID mid-conversation, whether the other side is a different ID or no ID, can make the Claude API drop earlier thinking blocks, which hold the reasoning from previous turns.

The reseller should send the same `passthrough` ID in the `anthropic-user-profile-id` header on every request of a conversation, including token counting calls. Conversations already in progress can be affected when the ID is first introduced. Send it anyway.